A wedding-planning startup is splitting its product in two. One part already runs on Managed Agents. The new part must check forty caterers for a date, and the team wants Claude to loop over the availability tool in a script instead of pausing for the model after each caterer.

That looping behavior is programmatic tool calling: Claude writes code that calls your tools within a code execution container. It is not available in Managed Agents, so the existing part of the product cannot use it. The Messages API is the only API listed as offering the feature.

The team therefore builds the caterer check as a `/v1/messages` request with the code execution tool, version `code_execution_20260120` or later, and a supported model such as Claude Opus 5.6 on the Claude API.